Talking-avatar videos in the QuickDesign CLI should always begin with Seedance R2V (Seedance 2.0 reference-to-video), says the QuickDesign skill. Scripted speech in UGC, or user-generated-content-style clips, depends on voice quality and continuity, and the budget alternative falls short on both: its text-to-speech does not match Seedance's native voice, and it offers no continuity through `--reference-audio`. For those reasons the skill tells users to keep spoken-script UGC away from Kling 3 Pro.